**Can I just watch the videos in the AI Fluency course, or do I need some kind of tool?**

You need access to a language model. In Claude Academy's "AI Fluency: Framework & Foundations" course, learners practice what they are learning by working directly with one, and that practice runs through the whole course. The exercise in the introductory lesson already lists a language model as a requirement and is estimated at 5-10 minutes. Claude works for this, and a free account at claude.ai is enough, because no paid subscription is required for the course activities. Any other language model or AI chatbot that you prefer is also acceptable.